**When I list managed agents through the Claude API, do I get just IDs and names, or the configuration too?**

The example response for List Agents (`GET /v1/agents`, Managed Agents beta) shows configuration on the agent object as well. The object has `type: "agent"` and an `id` that starts with `agent_`, such as `agent_011CZkYpogX7uDKUyvBTophP`.

Descriptive fields are `name`, `description` and `metadata`. Configuration fields are `system`, `model`, `tools`, `skills`, `mcp_servers`, `multiagent` and `execution_identity`. The object also carries `version` and the fields `created_at`, `updated_at` and `archived_at`. In that example, `version` is `1`, `multiagent` and `archived_at` are null, and `execution_identity` is `{"type": "service_account"}`.